**I figured `history.md` in an ai-governance-legal matter was a scratch file I read from top to bottom, oldest first. Is that how it works?**

No. In the matter-workspace skill from Anthropic's claude-for-legal repository, each matter's `history.md` is an append-only event log, and the most recent entry sits at the top. Free-form working notes belong in `notes.md`. The log starts with one dated entry:

```markdown
## [YYYY-MM-DD] — Matter opened

Intake completed. Slug: `[slug]`. Status: active.
```

Beneath that, the seed leaves room for any initial context worth preserving beyond `matter.md`. The template's example is "Opened in response to inbound MSA draft from [counterparty]."